`enabled_events` (Java, PHP: `enabledEvents`; C#, Go: `EnabledEvents`) is where an organization webhook endpoint is subscribed, through the API, to Enterprise Frontier Safeguards (EFS) status changes:

```json
"enabled_events": ["user_profile.program_status_updated"]
```

Organization webhooks are available only on Claude Platform. An organization that is approved to offer EFS usually doesn't need to request access to them. When registering an endpoint returns a 403 or 404 error, the webhook registration fixes are the procedure to follow.